**Who reads the file when Claude asks to view it**

Reading the file is the application's job, because the Claude text editor tool (`str_replace_based_edit_tool`) is client-side. Once the contents are loaded, the conversation continues in a fresh Messages API request with unchanged `tools` and three messages in order: the user's original prompt, the assistant turn containing the `view` call as a `tool_use` block, and a new `user` message. That last message carries the file text and the call's `id` in a block of type `tool_result`.

```json
{
  "role": "user",
  "content": [
    {
      "type": "tool_result",
      "tool_use_id": "<id of the tool_use block>",
      "content": "<file contents>"
    }
  ]
}
```